`client.messages.batches.results(messageBatch.id)` gives TypeScript code access to the per-request outcomes of a batch in Claude's Message Batches API. The call is awaited, and the value that it resolves to is iterated with `for await`. Each item has a `result.result.type` of `"succeeded"`, `"errored"`, `"canceled"` or `"expired"`, which a `switch` statement can branch on.

```typescript
for await (const result of await client.messages.batches.results(
  messageBatch.id,
)) {
  switch (result.result.type) {
    case "succeeded":
      console.log(`[${result.custom_id}] Succeeded`);
      break;
    case "errored":
      console.log(`[${result.custom_id}] Errored`);
      break;
    case "canceled":
      console.log(`[${result.custom_id}] Canceled`);
      break;
    case "expired":
      console.log(`[${result.custom_id}] Expired - resubmit`);
      break;
  }
}
```